**Interpreting the result of a file read (TypeScript Agent SDK)**

After reading a file with `readFile()` in the TypeScript Agent SDK, an application can tell whether it received the whole file, where the file is, and what format the data has. A file that exceeded the `maxBytes` cap arrives cut at that size with `truncated` set. The resolved absolute location is in `absPath`. The data itself is in `contents`, as text by default or as base64 when the request specified `encoding: 'base64'`, which the response confirms with an `encoding` of `'base64'`. These fields belong to the type `SDKControlReadFileResponse`.